**I assumed `createMcpHandler` checks bearer tokens on its own. Can I expose my MCP server publicly as it is?**

That assumption is wrong: in v2 of the MCP TypeScript SDK, the handler from `createMcpHandler` verifies no tokens. For a server exposed beyond localhost, put `requireBearerAuth` from `@modelcontextprotocol/express` in front of the route:

```typescript
const serverUrl = new URL("https://mcp.example.com/mcp");
const requireAuth = requireBearerAuth({ verifier, requiredScopes: ["mcp"], expectedResource: serverUrl });
app.all("/mcp", requireAuth, (req, res) => void nodeHandler(req, res, req.body));
```

In this code, `verifier` is the `OAuthTokenVerifier` you write to check each token, `app` comes from `createMcpExpressApp`, and `nodeHandler` is the result of `toNodeHandler(handler)`. The `expectedResource` option is your server's own URL.